**New project, and a tutorial told me to set a thinking budget**

*A blog post I'm following for the Claude API puts `budget_tokens` in every request. I'm starting from nothing. Should I copy that?*

Only if adaptive thinking isn't available for what you're running. That parameter belongs to extended thinking, a setting for earlier Claude models in which `budget_tokens` gives Claude a fixed thinking budget. Extended thinking is deprecated, and its remaining role is to cover the cases where adaptive thinking can't be used.

If you inherit requests that already set `budget_tokens`, migrating them means moving to adaptive thinking and effort. In request terms, adaptive thinking is `thinking.type.adaptive`, and effort is controlled through `output_config.effort`.